The error comes back instantly, which puzzles the developer of a screenwriting assistant written in Rust. She asked Claude for a full second act, set `max_tokens` (the cap on output length) to 40,000, and called `create()`. No text arrives at all, and shorter scenes still work.

This is expected behavior in the Claude API Rust SDK. With the default timeout, the non-streaming `create()` call fails before it sends anything whenever `max_tokens` is above 21,333. The request never leaves her machine. A value of 40,000 is over that line, so the request has to be streamed, meaning the reply is delivered as a series of events:

```rust
let params = params.max_tokens(40000);
let mut stream = client.messages().create_stream(params).accumulate().await?;
let message = stream.final_message().await?;
```

Here `create_stream` replaces `create()`, `accumulate()` makes the stream build the whole message, and `final_message()` hands back the finished act.